A Claude Cowork user can describe a task without naming any playbook, and Claude still picks up the installed one that fits, because it recognizes the match and loads the playbook by itself. A user who prefers to direct the choice can do so with a phrase such as "use the board memo drafting skill." Both routes, automatic and explicit, lead to the same thing: a skill, the folder of files and resources that teaches Claude how to do one kind of work.